# Questions and answers: getting an Anthropic program into your Claude Console organization

**Where does an organization ask for the Cyber Verification Program or for a model that might not be generally available?**
Applications go through Anthropic's Verification Portal. It shows which programs are available to you, and you apply there.

**Our application was approved. Can people use the program right away?**
One more step is needed. On approval, Anthropic issues a "program" to your organization, and the organization must assign it to a group of its people before it can be used. In the Claude Console, programs apply to workspaces, automatically for some programs and by assignment for others.

**Can workspaces be enabled for a program before Anthropic has issued anything?**
No. The organization must already have a grant, and grants appear in the Console only after Anthropic issues one to that organization.

**Who in the organization can see and manage grants?**
Only a person with the organization Admin role in the Console. Members in any other role can neither view grants nor manage them.

**I cannot find the Grants page. What does that mean?**
Its absence has two explanations that match the two prerequisites above: your organization has no grant yet, or you are not an organization Admin. The people to contact are your Anthropic account team or your admin. If you know that you are an organization Admin, the remaining explanation is that no grant has been issued yet. If you hold another role, the page is unavailable to you whether or not a grant exists, and your admin is able to check.